# How to prepare your working tree before typing `/ship` in Claude Code

Claude Code's `/ship` command opens a pull request for your change, and it can gather a lot on the way: every uncommitted change, including new files, and every commit you haven't pushed. Work through these steps first so that only the intended work reaches the pull request.

**1. Set aside files that don't belong.** In your shell, list what has changed, then stash each unwanted file separately:

```bash
git status
git stash push -u -- <file>
```

Commits that aren't ready need different handling: move them to another branch.

**2. Read your files for secrets.** `/ship` looks only at file names, such as `.env`, and does not inspect contents. A permission deny rule offers no protection here either. With `Read(./notes.txt)` denied, `notes.txt` can still end up in the commit.

**3. In a public repository, make the commit yourself.** `/ship` doesn't commit in public repositories. Commit on a branch other than the default branch, then run the command.

**4. Check your remotes on GitLab, Bitbucket, or Azure DevOps.** When a clone from one of these hosts has more than one remote, push a new branch yourself before you type `/ship`.

**5. Restore your files afterward.** Once the pull request is open and reviewed, Claude keeps checking it and pushing fixes, a phase called the watch. Wait until the watch ends, then bring each stashed file back:

```bash
git stash pop
```